The "Present" step of List Mode, in the Common Room plugin's prospect skill, sets how Claude shows a seller's list after scoring it. Rows rated Strong, the first of the four fit ratings, appear at the top, and counts are included. The results go into a table of six columns, where CR stands for Common Room:

```
| Name / Company | Identifier | In CR? | Fit | Why | Proposed action |
```